Rate limiting on the Compliance API is pooled: every `/v1/compliance/*` endpoint draws on one limit of 600 requests per minute. The limit applies to each parent organization, or to each organization in the case of a standalone Claude Console organization (one with no parent). The two session families are treated differently. Local session endpoints count against the shared limit and nothing else, whereas remote session endpoints have a second request budget on top of it.